A developer of a real-estate listing checker offers a "no browsing" mode. His plan is to loop over every browser action and switch it off, and he also wants to reword one action's description along the way.

The Claude API rejects both ideas. In a client toolset such as `browser_toolset_20260801`, one entry that declares Anthropic-defined member tools, the `configs` object is keyed by member name. Each value accepts just `enabled` and `defer_loading`. Any other field is rejected, and so is an unknown member name. A `configs` that disables every member is rejected too, so his "no browsing" mode should leave the entry out of `tools`.

He needs to list only what he changes. Omitted members keep their defaults, and an absent value, `{}` and a restated default all mean the same thing.

```json
{
  "type": "browser_toolset_20260801",
  "configs": { "javascript_exec": { "enabled": true } }
}
```